**Is semver mandatory for the MCP Registry?**

No. Semantic versioning (semver.org), the scheme behind strings like `1.0.0`, is what the MCP Registry recommends as a best practice for the `version` field in `server.json`, but it is not required. The registry, which is in preview, supports any version string format, so `v1.0` or `2025-06-18` are accepted too. There is one exception: strings that look like ranges of versions, such as `^1.2.3` or `1.x`, are prohibited. Keep in mind that a version which cannot be parsed as a semantic version is always marked "latest" when you publish it.